**Thinking tokens in the `task_budget` count**

`task_budget` covers everything Claude spends in an agentic loop, and thinking is on that list next to tool calls, tool results and output. The setting is a Messages API beta (header `task-budgets-2026-03-13`). With adaptive thinking, in which Claude determines when and how much to think, this accounting has a direct effect: on a supported model such as Claude Sonnet 5.6, thinking scales down as the remaining budget depletes.